While building a test harness, a QA engineer at a travel agency wants to look up a customer interaction, modify it, and then delete it when the test ends. The first two steps are covered by the Zoom Contact Center API; the third is not listed under its Engagements tag. The Zoom plugin's endpoint reference shows GET `/contact_center/engagements/{engagementId}` for fetching an engagement (`getEngagement`) and PATCH on that same path for updating it (`updateEngagement`). The Engagements tag contains 8 operations in total, made up of one POST, one PATCH and six GETs, and none of them is a DELETE. The engineer's harness can read and update an engagement through this tag but should not plan on a delete call from it.